# Design note: filters and breakdowns in the per-user usage report

The Claude API's legacy endpoint `GET /v1/organizations/analytics/user_usage_report` (Claude Enterprise plan, `read:analytics` scope) offers two ways to slice data. A filter narrows which usage is counted. The `group_by[]` parameter splits each user's row into one row per value of a dimension. Most filters have a matching dimension:

| Filter | Values | `group_by[]` dimension |
|---|---|---|
| `models[]` | models; all by default | `model` |
| `products[]` | product surfaces; all by default | `product` |
| `speeds[]` | `fast`, `standard` | `speed` |
| `context_windows[]` | `0-200k`, `200k-1M` pricing tiers | `context_window` |
| `inference_geos[]` | `global`, `us`, `not_available` | `inference_geo` |
| `slack_channel_ids[]` | Slack channels | `slack_channel_id` |
| `claude_tag_categories[]` | `dm`, `engaged`, `monitoring`, `proactive`, `scheduled` | `claude_tag_category` |
| `claude_tag_user_ids[]` | Slack user IDs | `claude_tag_user_id` |
| `rbac_group_ids[]` | `rbac_group_...` IDs or bare UUIDs | `rbac_group_id` |

These nine dimensions are the same ones the bucketed `/usage_report` endpoint accepts. A further filter, `user_ids[]`, selects people by tagged user ID. No array filter takes more than 100 items.

Several details affect a design. The region value `not_available` selects rows whose inference region is unset. The category filter applies to Claude Tag, which is Claude in Slack, and uncategorized usage never passes it. Group filtering is historical: a row qualifies when its user was in any listed RBAC group on the UTC day of the usage, while usage lacking group attribution is always dropped. Finally, the `claude_tag_user_id` breakdown cannot be combined with `group_by[]=rbac_group_id` or with the `rbac_group_ids[]` filter.